**Turn is incomplete, token is missing. Bug?**

Not necessarily. In Resumable Messages (beta) on the Claude API, some responses stop without a resumption token, so your client needs a path for that case. You have three options for an unfinished turn:

- **Retry:** resend an earlier resuming request with its token and blocks, and discard the later responses. This works only until that token expires, and server tools can run again.
- **Start again:** send the request without a token and without the turn's blocks, and clear the turn's output from your display.
- **Ask Claude to continue:** prepare the turn's blocks, then send a `user` message after the complete ones.

When the context window is full, shorten the conversation and start again. The `end_turn` and `tool_use` stops follow their own steps.